Marta, a security engineer at a software company, wants to answer a simple question about an internal agent built on the Claude Agent SDK: what did it do for each employee? She already collects logs in a Security Information and Event Management (SIEM) platform.

The Agent SDK's OpenTelemetry log events cover this once end-user identity is attached through `OTEL_RESOURCE_ATTRIBUTES` on each `query()` call. These events then form a per-user audit trail that she can forward to the SIEM:

* `tool_decision` and `tool_result` record allowed and denied tool calls and their results, apart from some refused calls.
* `mcp_server_connection` records MCP server connections and connection failures.
* `permission_mode_changed` records permission mode changes from `setPermissionMode()` or `set_permission_mode()`.

Because of the exception in the first item, Marta should not expect every refused call to appear. Without the injected identity, the events point only to the service's credential.